Two routes exist for adding an OpenTelemetry destination on Claude Models on Google Cloud (Anthropic managed): the Admin API and the Claude Console. Both call for the `roles/claude.admin` role. Once the destination is added, it receives the spans that the API exports for your requests. The feature is API tracing, and it reached this platform on December 15, 2026.